GetThread is the Claude Managed Agents (beta) operation that retrieves one session thread, meaning one subagent's event stream in a multiagent session.

```
GET /v1/sessions/{session_id}/threads/{thread_id}
```

The returned thread carries five named pieces of information: an `agent` snapshot, `status`, `parent_thread_id`, `stats` and `usage`. Python and TypeScript callers use `client.beta.sessions.threads.retrieve`; the Go SDK names the method `client.Beta.Sessions.Threads.Get`.